Diego, on his company's Team plan, started Claude Code with his Discord plugin passed to `--channels`. The server connected and its tools responded, so he assumed everything was fine. Yet nothing he typed in Discord appeared in the session, and he reinstalled the plugin twice.

The plugin is a Claude Code channel, an MCP server that pushes events into a running session (research preview). In organizations where the managed setting `channelsEnabled` is required, meaning claude.ai Team and Enterprise plans and Console organizations that deploy managed settings, a disabled or unset value produces exactly this pattern. The MCP server still connects and its tools work, but channel messages don't arrive. Claude Code shows a startup warning telling the user to have an admin enable the setting. Diego's fix is to ask an admin to set `channelsEnabled` to `true`.